The `IChatClient` integration in the Anthropic C# SDK is an implementation of that interface, which comes from the `Microsoft.Extensions.AI.Abstractions` library. It lets `AnthropicClient`, and also `Anthropic.Services.IBetaService`, be used with other libraries that integrate with these core abstractions. One example is the MCP C# SDK (`ModelContextProtocol`), whose tools can be used directly with an `AnthropicClient` exposed through the interface.